**Which collection answers which question in the fraud-review example**

Someone inspecting the Claude Cookbook fraud-review agent, built on Claude Managed Agents with MongoDB Atlas, can pick a collection by the question at hand. Whether a case is still pending or has moved to approved or rejected is recorded in the operational collection, `transactions`. The verdict itself, never changed once written, sits in `transaction_decisions`. A history that only grows, with new entries appended, is kept in `audit_events`. Detecting a double spend relies on the documents in `mandate_receipts`. These four collections together carry the agent's state.